# Code review: a Deny statement that covers less than intended

**Context.** A pull request adds an IAM policy for a role on Claude Platform on AWS. Its description says the target workspace must never hold files or batches. The `Deny` statement lists two actions, `aws-external-anthropic:CreateBatchInference` and `aws-external-anthropic:CreateFile`, and this is the only policy attached to the role.

**Comment 1: the denial stops at creation.** These two actions block new batches and new uploads and nothing more. Getting, listing and deleting files, and getting, listing, canceling and deleting batches, each have their own IAM actions. None of them is denied until it is named in the statement. Since the stated goal is a complete lockdown, please extend the list to nine actions:

```json
{
  "Effect": "Deny",
  "Action": [
    "aws-external-anthropic:CreateBatchInference",
    "aws-external-anthropic:CreateFile",
    "aws-external-anthropic:GetFile",
    "aws-external-anthropic:ListFiles",
    "aws-external-anthropic:DeleteFile",
    "aws-external-anthropic:GetBatchInference",
    "aws-external-anthropic:ListBatchInferences",
    "aws-external-anthropic:CancelBatchInference",
    "aws-external-anthropic:DeleteBatchInference"
  ],
  "Resource": "arn:aws:aws-external-anthropic:us-west-2:123456789012:workspace/wrkspc_01AbCdEf23GhIj"
}
```

Watch the spelling of `ListBatchInferences`, which is plural, and keep the `aws-external-anthropic:` prefix on every entry.

**Comment 2: the role cannot do anything yet.** A policy made only of `Deny` statements grants no permissions. If the role is supposed to run synchronous inference, attach an Allow policy too. The managed policy `AnthropicInferenceAccess` works, as does a custom policy allowing synchronous inference on this one workspace. The pairing makes Comment 1 matter more: `AnthropicInferenceAccess` includes the `Get*` and `List*` wildcards along with `CancelBatchInference` and `DeleteBatchInference`, so a two-action Deny would leave those permissions in place.